Three months ago a portfolio manager wrote up his reasons for holding an industrial company. New quarterly numbers have arrived, and he wants them folded into that written case without starting over. A colleague across the desk has a fresh idea and no write-up at all.

Both can use the `/thesis` command in the equity-research vertical plugin of Anthropic's anthropics/financial-services repository. The command tells Claude: "Load the `thesis-tracker` skill to create a new thesis or update an existing one with new data points." Skills are among the building blocks that the repository's vertical plugins bundle, alongside slash commands and data connectors. Because the command hands both jobs to `thesis-tracker`, the manager runs `/thesis` to update his thesis with the new data points, and his colleague runs it to create one. The repository notes that such work product is staged for human sign-off and makes no investment recommendation.